Tom maintains his team's onboarding notes, and one old entry puzzles him: a colleague was told `Admin permissions required` while setting up the GitHub app from Claude Code, and the colleague got past it by approving their login for the company's single sign-on.

The version explains it. Before Claude Code v2.1.273, `/install-github-app` showed `Admin permissions required` when the GitHub CLI token wasn't authorized for an organization enforcing SAML single sign-on. From v2.1.273 the same condition produces `Single sign-on authorization needed`.

For the single sign-on cause, Tom's notes should say to run the command below, authorize the organization when GitHub prompts, and rerun `/install-github-app`:

```bash
gh auth refresh -h github.com -s repo,workflow
```

A personal access token in `GH_TOKEN` is authorized through **Configure SSO** at github.com/settings/tokens.